An agent that works only on code may have no use for searching or fetching web pages. When that Claude Managed Agents agent is declared with the beta Anthropic Terraform provider, each unwanted tool gets an object whose key is the tool name and whose value sets `enabled = false`. Don't copy the shape from an API request body, since the two can differ. The objects are collected in the `configs` list within `agent_toolset_20260401`:

```hcl
configs = [{ web_fetch = { enabled = false } }, { web_search = { enabled = false } }]
```